Get Federation Issuer is a Claude API endpoint that retrieves a single federation issuer by its ID. It belongs to the beta organization endpoints in the Claude API reference and uses this method and path:

```
GET /v1/organizations/federation_issuers/{federation_issuer_id}
```

A federation issuer is an external OIDC identity provider that an organization has registered. The call needs an OAuth access token with the `org:admin` scope, and it does not accept Admin API keys.